**Remove from**, followed by the place's name, is an option on a workspace's or channel's own page in Claude Tag. It appears in a bundle's row menu under **Claude's access**, and selecting it takes the bundle off at once. It works when the bundle, a set of access for Claude in Slack, was added to that place directly, whether from the bundle's page or from the place's page.